Switching off extra usage for an organization does not erase the `amount` on its `organization` spend limit; the value is retained and takes effect again once extra usage is back on. While extra usage is off, the `organization` limit shows `false` in a read-only boolean that stays `true` on every other limit. That boolean is `is_enabled`, and it can be read through the Claude API's beta endpoint `GET /v1/organizations/spend_limits` with the header `anthropic-beta: spend-limit-reads-2026-09-26`.